A backend developer named Lena wrote a small script to rename her company's event receiver. The ID is right, the key is right, and still the Claude API answers `404`, as though the route were misspelled.

Her script omitted a header. Organization webhook endpoints are in beta, and every call to `POST /v1/organizations/webhooks/{webhook_endpoint_id}` must carry `anthropic-beta: webhooks-2026-10-07`. Without it, the response is `404`, exactly as if the API did not exist, so the status gives no hint that a header is missing. Adding one line fixes it:

```bash
-H 'anthropic-beta: webhooks-2026-10-07'
```

Should the `404` persist with the header in place, another cause is possible: Anthropic turns organization webhook endpoints on per organization, and requests return `404` until that happens.